A translation bureau's tool downloads Claude project files without trouble, so its developer assumes the same credential can also fetch an event timeline and a list of groups. Both new calls are refused.

The key holds only `read:compliance_user_data`. In the Claude Platform Compliance API, that scope (a permission attached to a key) opens neither the Activity Feed nor organization data. `GET /v1/compliance/activities` answers with a 403 `permission_error`:

```text
Missing required scopes. Got: ['read:compliance_user_data'] Needed one of: ['read:compliance_activities', 'read:org_audit']
```

The organization-data endpoints, including groups, return the matching error:

```text
Missing required scopes. Got: ['read:compliance_user_data'] Needed one of: ['read:compliance_org_data', 'read:org_audit']
```

A Compliance Access Key can't gain scopes after creation. The developer creates a new one with `read:compliance_activities` and `read:compliance_org_data` selected alongside `read:compliance_user_data`, then points the tool at it.